Each of the three core Model Context Protocol (MCP) primitives serves a different part of an application ecosystem. Tools serve the model, which is Claude. Resources serve the app, and prompts serve its users. The party served is also the party in control: Claude decides when to call tools, application code decides when to fetch resources, and users decide when to run prompts.